**Q: If I ask Claude to run cost basis in TRES Finance while a colleague's calculation is still going, or right after one finished, what is it supposed to do?**

A: The tres-cost-basis skill in the TRES Finance plugin tells Claude to check the calculation status before starting anything, and the next move depends on the value. With `IN_PROGRESS`, Claude says the calculation is already running and offers to wait for it. With `DONE`, it shows when the calculation last finished and asks whether you want to recalculate now or view the existing results; it triggers a new run once you confirm. With `ITEM_NOT_FOUND`, meaning the organization has never calculated cost basis, the instruction is to trigger the calculation directly.